**I work in two Claude workspaces. How can I tell which one `ant apply` is about to touch?**

Read the plan. In an interactive terminal, `ant apply` (`ant` CLI 1.30.0 or later) prints it before changing any Claude API resource. A first run looks like this, in part:

```text
Resources will be created with
  credentials   API key (ANTHROPIC_API_KEY)
  host          api.anthropic.com
  organization  1b0c2a4d-6c1f-4f0e-9a57-2e8d1c3b4a5f
  workspace     wrkspc_01JwQvzr7rXLA5AGx3HKfFUJ
```

Below the credentials, host, organization and workspace comes a create or update for each file. The command then waits at `Apply these changes? (y)es / (n)o / (d)etails`. Answer `d` to look closer before deciding: it shows the fields of each new resource, or a field-by-field diff of each update.